**Q: The keys on the Claude Console's API keys page are just labeled "API key." Which kind are they, and are they all the same type?**

They're Developer API keys. The Claude Console shortens the name to "API key" and lists these keys on its **API keys** page. A Developer API key is the kind that works with the APIs that call Claude, such as Messages, Files, and Managed Agents, as opposed to an Admin API key, which is for managing and reporting on an organization.

Developer API keys come in more than one type, including personal keys and service account keys. A service account is a named identity in your organization that isn't a person.